**Does Dreams work with the Claude 5.5 models?**

*We're moving to Claude Opus 5.5 and Claude Sonnet 5.5, and a teammate said Dreams doesn't support either. Still true?*

Your teammate's information is out of date. Dreams, a Claude Platform feature, added support for three models on October 1, 2026: Claude Opus 5.5, Claude Fable 5.1, and Claude Sonnet 5.5. Both models in your migration plan are on that list, and Claude Fable 5.1 is an option as well. The October 1 announcement labels Dreams as a research preview, so that status applies when you use it with these three models.